**Time buckets in the `data` array of Get Cost Report**

Each element of `data` in a response from the Claude API's legacy `GET /v1/organizations/cost_report` is a time bucket with three fields. `starting_at` marks the inclusive start, `ending_at` marks the exclusive end, and `results` is an array of cost items. A daily bucket runs midnight to midnight UTC:

```json
"starting_at": "2025-08-01T00:00:00Z",
"ending_at": "2025-08-02T00:00:00Z"
```

An interval with no costs still gets a bucket, with an empty `results` list. For new integrations, `GET /v1/organizations/analytics/cost` takes the place of this endpoint.